**Q: What replaces MCP's Logging feature? I maintain a stdio server and want to know where my log output should go.**

Write your logs to `stderr`. When revision 2026-07-28 of the Model Context Protocol (MCP) specification deprecated the Logging feature (SEP-2577), it suggested two migrations: log to `stderr`, which is the option for the stdio transport, or use OpenTelemetry. Either one fits your server. Your current use of MCP Logging will not stop working immediately, because the feature remains fully functional during the deprecation window. It is scheduled for removal, though, and new implementations should not add support for it.